Before Claude can help a paralegal with a draft, she spends time hunting for background in other systems and pasting it into the chat. She would like Claude to reach that material directly.

Among the guidance for lawyers adopting AI that Anthropic drew from the experience of its Associate General Counsel Mark Pike, published December 8, 2025, is this: use MCP to connect knowledge sources. MCP stands for Model Context Protocol, and it allows information from other systems to be pulled into Claude. The stated benefit is that pulling in this information means surfacing the right context at the right time. Anthropic's legal team applied it to privacy impact assessments: MCP servers connected Claude to a Google Drive folder of previous assessments, and a lawyer might then ask Claude to write a new one based on that folder.